**The `beta_tool` decorator**

`beta_tool` is a decorator in the Anthropic Python SDK that makes a Python function accessible to Claude as a tool. It extracts the function's arguments and its docstring and provides both to Claude as tool metadata. The Claude Cookbook recipe "Automatic context compaction" (November 24, 2025, SDK 0.74.1 or later) applies it to the functions of a customer service agent:

```python
from anthropic import beta_tool

@beta_tool
def get_next_ticket() -> dict:
    """Retrieve the next unprocessed support ticket from the queue."""
    ...
```